Auto mode is the Claude Code mode in which the Claude Security plugin works best. It lets the plugin's multi-agent vulnerability scan proceed without a permission prompt at each step. This is a recommendation for any job you start with `/claude-security`, whether you pick it from the menu, pass it as arguments, or describe it in plain language.